**Three habits for agents with thinking**

Every Claude API agent that uses thinking needs three habits. First, read content blocks by type (`thinking`, `tool_use`, `text`), because a response may have no thinking block. Second, send each response back whole, so that thinking blocks return unchanged; edited or rebuilt thinking blocks draw a 400 error in a tool loop. Third, only add to the message history, since preserved thinking ties each thinking block to what came before it.